**What goes in `CLIENT_ID`?**

*I pasted some Sign in with Claude code into my Python project and it has a `clid_` string near the top. Can I keep it, or make up my own?*

Neither. That string is a placeholder that shows the format, and the real value comes from registering your app. Set up your sign-in app first, then copy its client ID from platform.claude.com into your code:

```python
# Copy from platform.claude.com after you register your OAuth app.
CLIENT_ID = "clid_01ABcDeFgHiJkLmNoPqRsTuV"
```

Replace the sample with your app's own ID. Registration comes before any of the sign-in code, since the authorization URL sends this value as its `client_id` parameter. Sign in with Claude is a beta service, so details can change.